The bucket was added an hour ago, but it can't be picked in the create-workspace form. A developer at a glass-bottling plant is stuck setting up an internal shift-handover summarizer and considers finishing the form with storage left blank.

That won't work. The Claude Console can't create a workspace with Enterprise Frontier Safeguards (EFS), a Claude Platform beta, unless a bucket is selected under **Sealed Safety Data storage**, the setting for where Anthropic sends encrypted prompts, responses, and model reasoning.

The first thing to check is **Test setup**. Buckets are added in the **Organization** view of the Data retention page, and workspaces can use one only after that test passes. If it has passed and the bucket still can't be selected, or if the Claude Console doesn't finish creating the workspace, contact your Anthropic account team.